Job seekers practising with a mock-interview coach should see feedback appear live, and afterwards the service has to store the whole reply along with its usage figures. The developer wants both from a single call.

The Claude API C# SDK handles this by collecting events while they are read. A `MessageContentAggregator` gathers the stream, `.CollectAsync(aggregator)` attaches it to the loop, and `aggregator.Message()` returns the final `Message` once the loop has finished:

```csharp
var aggregator = new MessageContentAggregator();
await foreach (RawMessageStreamEvent streamEvent in client.Messages.CreateStreaming(parameters).CollectAsync(aggregator))
{
    if (streamEvent.TryPickContentBlockDelta(out var delta) &&
        delta.Delta.TryPickText(out var text))
    {
        Console.Write(text.Text);
    }
}
Message message = aggregator.Message();
```

Here `parameters` is a `MessageCreateParams`. The resulting `message` carries content, tool inputs, stop reason and usage. A follow-up `.Aggregate()` call does not belong here, as another pass over the stream sends a new request. For `client.Beta.Messages`, the collector is `BetaMessageContentAggregator`.